**First try at a follow-up turn: I sent `"thread": {"type": "continue"}` and got a 400 with no error code to look up. What did I miss?**

The request lacks `previous_message_id`, which tells the Claude Messages API which stored response to continue from:

```json
"thread": {"type": "continue", "previous_message_id": "<previous response id>"}
```

The missing code is normal. With message threads (beta, header `message-threads-2026-08-12`), some 400s carry no `error_code`. Omitting `previous_message_id` is one example, and sending `system` or `tools` on a continue request, even as `null`, is another. Write your error handling so that a 400 without `error_code` has its own branch instead of assuming the field is always set.